A climbing gym's membership service has finished running a lookup that Claude asked for, and the answer is sitting in a variable. The developer maintains a chat widget on the Claude Messages API and an agent on Managed Agents, and wants to know whether one piece of code can return the answer to both.

The return path differs. With the Messages API, the output of a custom tool (a function the developer defines and runs) goes back as a `tool_result` block, sent in the next request after the response that contained the `tool_use` block. With Managed Agents, the call arrives as an `agent.custom_tool_use` event, and the application replies to an allowed call with a `user.custom_tool_result` event.

The lookup logic can be shared, but the gym needs two thin wrappers around it: one that builds a block for a follow-up request, and one that sends an event.